**`join` crashes on the last entry, and what about paging?**

*Python SDK, listing a Claude workspace's rate limits with inherited values. `', '.join(entry.models)` blows up on one entry. Also, must I follow `next_page` myself?*

The crash comes from a group with no model list: `entry.models` is null for the `batch` group, so test it before joining. Paging needs no code, because the loop fetches further pages automatically:

```python
client = anthropic.Anthropic()

rate_limits = client.organization.workspaces.rate_limits.list(
    "wrkspc_01JwQvzr7rXLA5AGx3HKfFUJ",
    include_inherited=True,
)

for entry in rate_limits:
    models = f" ({', '.join(entry.models)})" if entry.models else ""
    print(f"{entry.group.type}{models}")
    for limit in entry.limits:
        print(f"  {limit.type}: {limit.value} ({limit.source.type})")
```

`limit.source.type` prints `workspace` for an override and `organization` for an inherited value. The Rate Limits API needs Admin API credentials; the default client reads the key from `ANTHROPIC_API_KEY`.